A developer at an insurance firm is building an admin table of the Slack channels where Claude is set up. She wants the oldest channels on top and 500 rows per call. Her request for 500 fails with `400`, and she can find no sort option.

Both results follow from the list rules of the Claude Tag API, which is in beta for Claude Enterprise organizations. Every list comes back newest first by `created_at`, and the API offers no alternative order. The `limit` parameter (`Limit` in the C# and Go SDKs) controls page size. Omitting it gives 20 items, and any value outside 1–100 is rejected with `400` on every list endpoint.

She can set `limit` to 100, the largest accepted value, collect all the pages, and reverse or sort the rows by `created_at` in her own code.